Telling a Monitor's script apart from a shell became possible by label in Claude Code 2.1.329. Before that release the script was reported as `shell`; since then it has been reported as `monitor`. The label appears in the `background_tasks` list given for Stop hooks and SubagentStop hooks.